**I have a model in my subagent definition and another in `CLAUDE_CODE_SUBAGENT_MODEL`. Which wins for a Claude Code agent team teammate?**

The definition wins, for a teammate spawned from it, unless something higher applies. For experimental agent teams, Claude Code uses the first of these that applies:

1. The model named for that teammate in your spawn prompt.
2. The subagent definition's `model`, for a teammate spawned from one. Here `inherit` selects the lead's model.
3. `CLAUDE_CODE_SUBAGENT_MODEL`, if set to anything but `inherit`.
4. The lead session's current model.

When an installed mod sets a model in its `agent.spawn` hook, that model takes the place of item 1. Setting `CLAUDE_CODE_SUBAGENT_MODEL_FORCE=1` (v2.1.257 or later) disables items 1 and 2, and the selected model is still checked against any `availableModels` allowlist.